Yoruba, Swahili and Bengali sit at the bottom of Anthropic's Global-MMLU table for Claude, where each score is a percentage of the model's English score. Claude Haiku 5.5 scores 87.0% in Yoruba, 94.0% in Swahili and 95.4% in Bengali. Claude Sonnet 5.6 scores 95.0% in Yoruba, 97.7% in Swahili and 98.0% in Bengali. Global-MMLU is the MMLU test set extended to 42 languages, of which the table reports English and 14 others.